An admin who wants to change whether shared dashboards show results from the sharer's connections can do so without switching all of Claude Data. That capability, called live sharing, can be turned on or off separately. Admins are also free to enable or disable Claude Data itself at any time. According to Anthropic's Claude changelog, both controls are found in Organization settings > Artifacts.